**Questions that untangle two common SDK mix-ups**

Who defines it, who invokes it, and whose context window does it use? In the workshop for the Python Claude Agent SDK, those three questions separate a main agent from a sub-agent. A second set asks who does the triggering, whether the model is aware, and what the purpose is, and it separates a tool from a hook. The `anthropics/agent-sdk-workshop` materials treat these two pairs as the ones that trip up newcomers, and they repeat the comparison tables on purpose.